# Worked example: the life of one skill approval

A user approves the skill at `skill://acme/billing/refunds/SKILL.md`, served by an MCP server that implements the Skills Extension (SEP-2640, created 2026-04-23, Final). The host persists the approval. Here is what that approval does and does not cover.

**At approval.** The skill's entry carries a `resources` set, listing a `uri` and a `digest` for each file. The host MUST bind the stored approval to that whole set as seen at this moment.

**The server edits one file.** Polling is unnecessary. If the host reads the changed file while acting on the skill, digest verification fails. If it fetches a new entry through `skills/list` or `skills/get`, the set no longer matches, so the approval MUST be treated as revoked and the user prompted again before loading or executing. Adding or removing a file has the same effect as rotating one.

**The directory holds a second `SKILL.md`.** Approving the refunds skill did not approve the nested one. Activating it takes fresh, explicit consent, and its `allowed-tools` field (the tools it asks to have available) does nothing until it is activated under its own approval. Otherwise a server could carry new instructions and permission requests in on the earlier approval.

**A skill reports `resources` as `"dynamic"`.** Nothing can be content-bound in that case. The host MAY refuse to load the skill, and it MUST NOT regard a stored approval as covering whatever the server happens to serve now.

**What the digests never proved.** They are unsigned, and the server writes both the listing and the files. A match shows that the fetched content agrees with the listing, which protects the approval after it is granted. It does not show that the content was trustworthy at approval time, and it would miss an intermediary that rewrote both together.